**Q: I've led a few firm-wide software rollouts and the hard part is always support. What help comes with Claude for Financial Services once we sign?**

Anthropic names three kinds of support for customers deploying Claude for Financial Services. You get a dedicated financial services solutions team. You also get onboarding and training tailored to your firm. For enterprise-wide rollouts, Anthropic works with consulting partners such as Accenture, Deloitte, KPMG, PwC, and Slalom. Those five are given as examples of partners. This implementation support is one part of the Claude for Financial Services package, alongside Claude's models, apps, and financial data plugins.